The operator of a video-sharing site for hobby cooks receives a complaint that a member uploaded a clip from a television show. She asks counsel whether the site is shielded from its users' uploads. The infringement-triage skill in the ip-legal plugin of anthropics/claude-for-legal covers this as the DMCA safe harbor, 17 U.S.C. § 512. When the accused is a service provider hosting user content, the skill tells Claude to flag whether § 512(c) applies. The conditions are a designated agent, a notice-and-takedown procedure, no actual or red-flag knowledge, no financial benefit attributable to infringement the provider could control, and expeditious takedown on valid notice. A repeat-infringer policy is also required. The safe harbor does not cover direct infringement by the service provider itself. Claude's flags go to counsel as threshold notes, and counsel decides.